# The three states of an MCP specification feature

The Model Context Protocol (MCP) has a Feature Lifecycle and Deprecation policy that describes how a feature of the specification is deprecated, how it is later removed, and what SDKs owe their users along the way. The policy came into force through SEP-2596. A SEP is a Specification Enhancement Proposal, and amending the policy takes a Process SEP.

The unit that the policy governs is the feature: a protocol message, a capability, a transport, a schema type, or a normative behavioral requirement of the MCP core specification. The specification document has a lifecycle of its own, in which revisions are Draft, Current, or Final, and the MCP versioning guide defines that one. Draft, Current and Final therefore describe revisions, while the states below describe features.

At any moment a feature holds exactly one state.

**Active.** The feature belongs to the Current revision. Implementers follow its normative requirements.

**Deprecated.** The feature is still in the specification, but its removal is scheduled and a migration path is documented. A new implementation should not adopt it. An existing implementation should finish migrating before the earliest removal date.

**Removed.** The feature has been deleted from `draft`, so the next Current revision will not contain it. Its description survives in the Final revision in which it last appeared. Any implementation that targets the next Current revision must not depend on it.

The strength of the wording differs between the last two states. Avoiding a Deprecated feature is a "should", whereas independence from a Removed feature is a "must" for implementations of the revision that lacks it.